An IT lead reviewing a colleague's setup notes for Claude Code spots `--ssl-revoke-best-effort` in the Windows install command and worries that it switches certificate safety off.

It does less than that. A revocation check asks whether a TLS certificate has been withdrawn. Some networks block that lookup, and curl on Windows then fails with `CRYPT_E_NO_REVOCATION_CHECK` or `CRYPT_E_REVOCATION_OFFLINE`. With best-effort checking, curl carries on when the revocation server cannot be reached, yet a certificate known to be revoked is still refused. Browsers treat revocation the same way.

So the flag fits the case in the notes, installing Claude Code from Command Prompt on a network that blocks the lookup:

```batch
curl --ssl-revoke-best-effort -fsSL https://claude.ai/install.cmd -o install.cmd && install.cmd && del install.cmd
```